**Q: I keep seeing `send_` in Ruby code that sends session events with the Anthropic SDK. Is the underscore a typo? I figured the method was just `send`.**

The underscore is part of the name. In the Anthropic Ruby SDK, the method for sending session events is `client.beta.sessions.events.send_`. Write it exactly that way, trailing underscore included.

The full path starts at your `Anthropic::Client` instance and runs through `beta`, `sessions` and `events` before reaching `send_`, so it lives in the client's beta namespace. If you trace your app with OpenTelemetry, calling `send_` inside a block such as `tracer.in_span("summarize_issues") do ... end` places the SDK span, and the API span within it, under your own span.